Handoff memos in the legal-clinic plugin, part of Anthropic's claude-for-legal GitHub repository, are the per-case documents produced at the end of a semester, and they stay on disk afterward. Historical handoffs are useful in two ways. They give the clinic its own record of case transitions, and they let students look at how a case evolved across semesters.